Switching an agent from `claude-opus-4-5-20251101` to `claude-opus-5-6`, or from `claude-haiku-4-5-20251001` to `claude-haiku-5-5`, does not remove the option of files that persist between conversations. The same holds for `claude-sonnet-5-6`, `claude-fable-5-2` and `claude-mythos-5-2`. Each of these models is on the supported list for the memory tool, a stable tool provided by Anthropic on Claude Platform and available on every Claude 4 and later model.